Dana, a marketing coordinator, uses her company's campaign brief plugin in Claude Cowork every week. One step still refers to a product line that was renamed, and she wants to fix the wording herself, but she can't find any way to change it.

That is how company-distributed plugins work. A Claude Cowork plugin (a bundle of skills) published through the organization's private marketplace can be used by teammates, but they can't edit it. Updates flow from whoever maintains the plugin, so Dana's move is to tell that person about the outdated name. If she would rather not have the plugin active in the meantime, she can turn it off. The exception is a plugin published as Required, which is installed and stays on.